**Q: I inherited a repo that calls `environments.work.poller` and has scripts running `ant beta:worker poll`. What is all this?**

You are looking at code for a Claude Managed Agents self-hosted sandbox. These names all belong to that feature:

- `EnvironmentWorker.run` and `handle_item`
- `environments.work.poller`, which involves `drain`
- `beta_agent_toolset`
- the `ant` CLI commands below

```
ant beta:worker poll
ant beta:worker run
```

`ant` is Anthropic's command-line tool, which exposes API resources as subcommands. Self-hosted sandboxes also involve webhook-driven wake, so a webhook handler in the same repo may be part of this setup too. The Self-Hosted Sandboxes page of the Managed Agents docs on platform.claude.com covers each of these names.